**Q: As I remember it, Zoom RTMS uses different status codes for a duplicate signaling connection and a duplicate media connection. Do I have that right?**

You do. In the `RTMS_STATUS_CODE` enum, code 8, `STATUS_DUPLICATE_SIGNAL_REQUEST`, reports a duplicate signaling connection, and code 16, `STATUS_DUPLICATE_MEDIA_DATA_CONNECTION`, reports a duplicate media data connection.

A third code is related. Code 15, `STATUS_MEDIA_DATA_ALL_CONNECTION_EXIST`, means that all media data connections already exist.

The RTMS data-types reference in the partner-built Zoom plugin for Claude lists all three. Error handling for connections that already exist therefore has one signaling code, 8, and two media data codes, 15 and 16, to tell apart.